Two codebases serve one school-timetabling product: a Python scheduler and a TypeScript admin service. A developer porting the prompt-size check from the first to the second copies the Python method name across unchanged, which is the wrong spelling for the other SDK.

Both Anthropic SDKs wrap the Claude API's token counting endpoint, `POST /v1/messages/count_tokens`, under slightly different names. The Python SDK uses an underscore:

```python
resp = client.messages.count_tokens(
    model="claude-opus-5-6",
    messages=[{"role": "user", "content": text}],
)
print(resp.input_tokens)
```

The TypeScript SDK uses camel case and is awaited:

```typescript
const resp = await client.messages.countTokens({model, messages});
console.log(resp.input_tokens);
```

Only the method name changes style. The count is read from `.input_tokens`, underscore included, in both languages. In each service, `model` should be the ID used for inference, because counts are model-specific.